**A fallback for the day the token can't be used**

Resuming normally relies on a token, but a turn sometimes has to be continued without one. A token expires after 24 hours, for example. To be ready for that case, an application keeps whatever partial text the paused response produced, next to the request and the complete blocks. In the Python SDK, the paused final message has the same fields as a response without streaming, so the partial text is in `incomplete_content`. Saving it is a recommended practice for Resumable Messages, which are in beta on the Claude API (`resumption-2026-10-08`).